**I heard tags always follow a claude.ai project through an upgrade, so there's nothing to check. True?**

Mostly, with one dated exception. An upgrade archives the classic project and creates a project in the new projects experience, and that upgraded project normally receives the classic project's tags. Projects upgraded on or before November 30, 2026, might need their tags added again, so check any upgrade from that window. When you re-add tags through the project tag endpoints (beta, header `ce-project-tags-2026-10-09`), use the upgraded project's ID. A tag set with the classic ID after the upgrade stays on the classic project and doesn't reach the upgraded one.